**My Claude Code guardrail blocked a command, so why did my other hook still log it?**

**Answer:** Matching hooks run in parallel, so a `deny` stops the tool call but not the other hooks. Take these two `PreToolUse` hooks, which run before Bash commands:

```json
{
  "hooks": {
    "PreToolUse": [
      {
        "matcher": "Bash",
        "hooks": [
          {
            "type": "command",
            "command": "jq -r .tool_input.command >> ~/.claude/bash.log"
          },
          {
            "type": "command",
            "command": "\"$CLAUDE_PROJECT_DIR\"/.claude/hooks/block-rm-rf.sh"
          }
        ]
      }
    ]
  }
}
```

The second entry is a script that exits 2 to deny commands containing `rm -rf`. When Claude attempts `rm -rf /tmp/build`, Claude Code blocks it, yet the line lands in `~/.claude/bash.log` because the logger already ran. Never depend on one hook's `deny` to suppress another hook's side effects.